**Obtaining the stored `.zip` of a Plugin version**

A single Plugin version's `.zip` archive can be downloaded from the Claude API exactly as it is stored. The request is a GET under the organization endpoints. It identifies the Plugin with `{plugin_id}`, identifies the version with `{version}`, and ends in `content`:

```
GET /v1/organizations/plugins/{plugin_id}/versions/{version}/content
```

Each request of this kind downloads the archive for one version. The Claude API calls the operation Download Plugin Version Archive.